**Two workspace variables, which one for `ant`?**

*`ANTHROPIC_WORKSPACE_ID` or `ANTHROPIC_GOOGLE_CLOUD_WORKSPACE_ID`? Could I set both to be safe? Using Claude Models on Google Cloud (Anthropic managed).*

Set only the Google Cloud one:

```bash
unset ANTHROPIC_WORKSPACE_ID
export ANTHROPIC_GOOGLE_CLOUD_WORKSPACE_ID=your-workspace-id
```

The flag form is `--google-cloud-workspace-id`. Setting both variables causes a problem. The `ant` CLI still sends the value of `ANTHROPIC_WORKSPACE_ID`, or of the `--workspace-id` flag, as an `anthropic-workspace-id` header, and requests to Claude Models on Google Cloud (Anthropic managed) must not carry that header. With this offering, the workspace ID is part of the request URL under `claude.googleapis.com`. Leave both `ANTHROPIC_WORKSPACE_ID` and `--workspace-id` unset whenever `ant` targets it.